A company's role in a data processing agreement (DPA) decides which table Anthropic's privacy-legal plugin uses for its positions. Acting as controller toward vendors, it gets columns headed "We require / Acceptable / Never accept"; acting as processor toward customers, it gets "Our standard / Fallback / Never". Differences between what the team said and what its DPA template contains are noted, and the term that draws an automatic no goes under "The one thing". All of this is the DPA playbook of the practice profile template in the claude-for-legal repository.